# Asynchronous tool calls in MCP: the Tasks Extension (SEP-2663)

SEP-2663, titled "Tasks Extension," is a Model Context Protocol (MCP) proposal on the Extensions Track. It was created on 2026-04-27 on behalf of the Agents Working Group and has reached Final status. The text is kept as a historical record of the design as it was accepted. Protocol changes made after finalization do not appear in it, so the current MCP specification and its changelog hold the authoritative requirements.

The central idea is the *task handle*. When a client sends a `tools/call` request, a server that uses the extension can answer with an asynchronous handle in place of the final result. The client then polls until the eventual result is available.

The proposal introduces these pieces:

- **Three methods:** `tasks/get`, `tasks/update`, and `tasks/cancel`.
- **A discriminator:** `resultType: "task"`. Because the result of a call can now take more than one form, this polymorphic-result discriminator marks the form that is a task.
- **A `Task` shape:** it carries the status of the task, any server-to-client requests that are in progress, and a final result or an error.

Task creation is server-directed. The client's part is to signal that it supports the extension, which it does by including the extension in its per-request capabilities. The server then decides, separately for each request, whether to materialize a task. A client that declares support therefore has to be ready for either outcome of a `tools/call`: an ordinary final result, or a handle that it must poll.